# Forum thread: leaving `helm upgrade` behind for our MCP tunnel

**Question.** We deploy our Claude Enterprise MCP tunnel (install name `mcp-tunnel`) with the chain below. We may switch to plain manifests or Argo CD. Which parts of our routine for deploying edited values carry over?

```bash
helm upgrade mcp-tunnel \
  oci://us-docker.pkg.dev/anthropic-public-registry/charts/tunnel:<chart-version>@<chart-digest> \
  -n mcp-tunnel \
  -f values.yaml &&
  kubectl -n mcp-tunnel rollout status deployment/mcp-tunnel &&
  kubectl -n mcp-tunnel get pods -l app.kubernetes.io/component=gateway
```

**Answer.** Your chain has a deploy part (`helm upgrade`) and a watch part (the two `kubectl` commands after each `&&`). The watch part is identical for all three tools. Only the deploy part is replaced.

*Plain manifests.* You still edit `values.yaml`, and you still point at the same chart, `oci://us-docker.pkg.dev/anthropic-public-registry/charts/tunnel`, pinned as `tunnel:<chart-version>@<chart-digest>`. Use the version and digest that you verified. In the directory that contains `values.yaml`, render and apply:

```bash
helm template mcp-tunnel \
  oci://us-docker.pkg.dev/anthropic-public-registry/charts/tunnel:<chart-version>@<chart-digest> \
  -n mcp-tunnel \
  -f values.yaml > rendered.yaml
kubectl apply -f rendered.yaml
```

Kustomize can deploy the rendered output in place of `kubectl apply`.

*Argo CD.* The values live in the Application. Edit them there, then start a manual sync.

With either option, run the watch part yourself afterward: first `kubectl -n mcp-tunnel rollout status deployment/mcp-tunnel`, then `kubectl -n mcp-tunnel get pods -l app.kubernetes.io/component=gateway`.